Halfway through ski season, a resort's trail-conditions chatbot is under a code freeze until the lifts close in April 2027. It runs on Claude Opus 5.5, and the on-call developer has just learned that a newer Opus exists. She asks whether the bot could go dark before the freeze ends.

The lifecycle status of Claude Opus 5.5 is "Active (legacy)". Legacy means it is no longer the current Opus model, and active means it is still available, so requests to `claude-opus-5-5` can continue. The model was released on September 22, 2026, and its retirement will come no sooner than September 22, 2027.

April 2027 falls before that date, so the freeze can hold. September 22, 2027 is the earliest possible retirement, not an announced shutdown day. She can use the off-season to consider migrating to Claude Opus 5.6, the current Opus model.